Priyanka, a junior engineer building a support bot for a meal-kit company, reads the first item of Claude's reply and finds only text, even though she expected a request to run her cancellation function.

The request sits later in the content list. In the sample output of the Claude Cookbook customer service agent recipe (Python SDK, published April 3, 2024, model set to `claude-opus-5-5` in the code), the first response to a cancellation request had the stop reason `tool_use`, the signal that Claude wants a tool run. Its content held a text block first, then a `tool_use` block with an `id` (`toolu_01W3ZkP2QCrjHf5bKM6wvT2s`), a `name` (`cancel_order`) and an `input`. The recipe selects the block by type instead of position:

```python
while response.stop_reason == "tool_use":
    tool_use = next(block for block in response.content if block.type == "tool_use")
    tool_name = tool_use.name
    tool_input = tool_use.input
```

The `id` is later sent back as `tool_use_id` with the result.